**I really want to get to the SRE agent in Anthropic's agent-sdk-workshop. Why is there a warmup that repeats the company briefing I already did?**

The repetition is deliberate. The `00-warmup` breakout exists so that you can practice assembling an agent from parts while the subject matter stays the same. The workshop describes the shift as going from a "guided tour" to "Lego assembly". In the guided demo you flipped three booleans, and in the breakouts you select tool categories, select sub-agents and edit the system prompt. The warmup lets you make that change on company briefings, a domain you already know, and only afterward move to an unfamiliar one such as support or SRE. When you reach `sre-agent`, the configuration style will already be familiar.